**Is there a separate install and versioning system for Claude Code mods?**

*I figured mods were a different thing from plugins and would need their own packaging. Where does the version go, and how do users get updates?*

A mod is a Claude Code plugin, one that has an entry file called the hooks module, written in JavaScript or TypeScript. It therefore follows the plugin route. As the author, you set the version in the plugin's manifest. The people who use the mod install it and later update it with the `/plugin` commands. How the mod reaches them depends on the audience: a directory or `.zip` for a few people, your own marketplace for a team, managed settings for an organization, or a public listing for anyone. Run `claude plugin validate` on the directory before sharing.